Does a shell user need to build a client object before reaching the Anthropic-operated Claude API through a Google Cloud project? With the `ant` CLI, no: there is nothing to construct. SDK users do create one, for example the beta `AnthropicGoogleCloud()` in Python, and then treat it like `Anthropic()`, issuing calls such as `client.messages.create(...)` or those under `client.beta.sessions.*`. Individual features are subject to the limits of the platform, which is Claude Models on Google Cloud (Anthropic managed).